`OTEL_EXPORTER_OTLP_PROTOCOL`, `OTEL_EXPORTER_OTLP_ENDPOINT`, and `OTEL_EXPORTER_OTLP_HEADERS` configure the OTLP exporter that Claude Code uses to send OpenTelemetry data. The first names the protocol, the second gives the address to export to, and the third carries authentication. The headers variable is needed only if authentication is required. Export them before you run `claude`.

```bash
export OTEL_EXPORTER_OTLP_PROTOCOL=grpc
export OTEL_EXPORTER_OTLP_ENDPOINT=http://localhost:4317
export OTEL_EXPORTER_OTLP_HEADERS="Authorization=Bearer your-token"
claude
```